**Q: In the riv2025 demo, creating the GitHub issue is all it takes to kick off the Canopy build, right?**

No. The CLAUDE.md in Anthropic's archived riv2025-long-horizon-coding-agent-demo repository lists three steps, and creating the issue is only the first. It asks for the Canopy demo app to be built as specified in BUILD_PLAN.md:

```bash
gh issue create --repo KBB99/riv2025-long-horizon-coding-agent-demo --title "[MVP] Canopy Build" --body "Build the Canopy app as specified in BUILD_PLAN.md."
```

Second, add a rocket reaction to the new issue. Third, run the "Agent Builder" workflow and pass it the issue's number:

```bash
gh workflow run "Agent Builder" --repo KBB99/riv2025-long-horizon-coding-agent-demo -f issue_number=<ISSUE_NUM>
```

In the Canopy deployment sequence, these steps come after the infrastructure and Docker image are deployed, the runtime reports `"status": "READY"` and `make reset` has run.